**How do people decide where `cache_control` goes in a Claude API request? Trial and error?**

No, placement shouldn't be improvised. `cache_control` markers configure prompt caching, and good placement rests on three things. First is the prefix-match invariant: what caches is a prefix that stays byte-stable across requests, so dynamic content above a breakpoint (a marked position) breaks the cache. Second, classify your inputs by how stable they are. Third, follow the known breakpoint patterns and check against the anti-patterns.

For agent loops, the robust shape is one explicit breakpoint on the static prefix plus top-level automatic caching for the tail. An explicit breakpoint matters when many independent conversations share a static prefix, because automatic caching amortizes only within one conversation.